**One person's Claude Desktop restart affecting others on Windows**

On a Windows computer with several people signed in, one person's automatic Claude Desktop version switch can end the tasks that the others are running. The target of the switch is the newest version present on the device, which might have been installed for a different user. Administrators of third-party (3P) deployments with `.msix` installs and `disableAutoUpdates` set should plan for both effects before shared computers receive the key that turns this restart on, `installedUpdateEnforcementEnabled`.